**Does Claude get screen control or a browser when the HIPAA configuration is on? I need to check my app on a local dev server.**

You can view the dev server, though screen control and the browser are off. In a Claude Enterprise organization with the HIPAA configuration applied (the setting that puts local Claude Code and Cowork sessions under Anthropic's Business Associate Agreement), the built-in browser in Cowork and the Code tab of Claude Desktop is not available. The Code tab's Preview pane still opens local development servers, so use that. Also unavailable are computer use, where Claude controls the screen, screenshot capture into Cowork, and Developer mode in Claude Desktop. An Owner has no setting to turn any of these on.